# Upkeep of a shared single agent

Anthropic's single-agent-loop-kit is a starter kit for moving a multi-agent system, in which a router or orchestrator sits in front of specialist subagents, toward one agent loop that loads skills and tools on demand. Turning a subagent into a skill and tools in the main agent is called a *fold*. Step 5 of the kit's skill, in `skill/steps/05-upkeep.md`, describes the habits that keep such an agent good when many teams add to it. It is run after the first fold, and again whenever the plan is finished or the model changes.

## What remains to trim

Much of the prompt cleanup has already happened by this point. Rules and descriptions that named a folded subagent came out with that fold and were scored with it. Upkeep deals with what no single fold owned:

- ordering rules between agents that are gone,
- rules that contradict each other,
- lines written for an older model.

Next comes `/claude-api prompt-audit`, run on the system prompt, the skills and the tool descriptions. The command flags instructions written for older models and proposes a diff, and each team can also run it on its own skills.

## The default is deletion

The kit's advice is "Delete by default." When behaviour is off, it holds, the fix is rarely one more sentence in the system prompt; usually it is a clearer skill or a better tool result.

## Closing the step

A check-in ends the step. It reports what was deleted, what the audit proposed, the comparison for the round, and the ownership file. The plan counts as finished when every row is ticked or carries a written reason for staying as it is.